**When an agent on your own server needs to search or fetch**

Searching and fetching take a setup step when Claude Managed Agents runs on a server you host yourself. An example from the hosted Tools guide that relies on either capability needs web tools turned on at the server first. Two things vary with the inference provider behind the self-hosted server: some fields of an agent definition, and which tools are offered for search and fetch. Check both against your inference provider when enabling web tools.